**Our export of Compliance API local sessions paused over the weekend. The saved page token has expired by now, surely?**

It is still accepted, but resuming carries a risk. A walk through `GET /v1/compliance/apps/sessions/local`, which lists Claude Enterprise sessions on users' machines, should finish within 24 hours of when it began. The cursor is the `next_page` value that you pass back as `page`.

An older cursor is re-evaluated against the current retention boundary. As a result, the walk can skip sessions whose oldest retained activity is about to age out of the retention period. Schedule exports so that the whole walk, from the first page until `next_page` is `null`, fits inside the 24-hour window.